**EFS card says "Ineligible". Now what?**

*No error message, just a badge on the card.*

Read the badge's tooltip. When the Claude Console marks a workspace's **Enterprise Frontier Safeguards** card **Ineligible**, the tooltip on that badge gives both the reason and what to do about it.

You find the card on the Data retention page after switching from **Organization** to the workspace at the top of the page. Enterprise Frontier Safeguards (EFS) is in beta on Claude Platform, and some workspaces are ruled out regardless: the Default Workspace can't use EFS, and a workspace that handles protected health information (PHI) must not be moved to it.